The Ocean Depths theme, part of the theme-factory skill in Anthropic's anthropics/skills GitHub repository, has a palette of four colors. Each has a name and a hex color code:

- Deep Navy: `#1a2332`
- Teal: `#2d8b8b`
- Seafoam: `#a8dadc`
- Cream: `#f1faee`

These values appear under the "Color Palette" heading of `skills/theme-factory/themes/ocean-depths.md`, the file that defines this professional and calming maritime theme.